# Review of a team runbook: first /ship on self-hosted GitLab

A teammate drafted these notes for connecting the company's GitLab server to `/ship`, the Claude Code command that commits, pushes, opens a pull request (a merge request on GitLab), and has Claude review it.

```
1. In the Claude Code CLI, type: /ship https://git.example.com/team/app
2. Accept the preselected answer when asked about the server.
3. If token steps are printed, follow them, and you're done.
4. To target develop, run /ship origin/develop once; plain /ship after that.
5. Pressing Esc before the push puts everything back.
```

**Line 1:** The address form is right, but a step is missing above it. `/ship` carries on to the commit and push, so the change must be ready first. Also say that the server receives the saved password or token, and that only a trusted server should be connected.

**Line 2:** Replace this with "select **Yes**". The preselected answer skips the commit and push that `/ship` would otherwise do. The question may appear before or after the token step.

**Line 3:** Two cases need covering. A dialog may ask for a token, and then you create one and paste it in. Printed steps are followed in another terminal, and the job isn't done until you retype the same `/ship` command once Claude's review has finished.

**Line 4:** GitLab, Bitbucket, and Azure DevOps need the base named each time, so every run is `/ship origin/develop`. On GitHub, you would open that pull request yourself.

**Line 5:** A commit that `/ship` already made survives the cancel. Add `git reset HEAD~1`, run in the shell, which undoes the commit and keeps the files.